The identifier `global.anthropic.claude-sonnet-5-5` selects Claude Sonnet 5.5 on Amazon Bedrock (bedrock-runtime), while the shorter `anthropic.claude-sonnet-5-5` selects it on Amazon Bedrock. Everywhere else the model is offered, the unprefixed `claude-sonnet-5-5` is the right value: the Claude API, Microsoft Foundry, Claude Platform on AWS, and Claude Models on Google Cloud in both its Google managed and Anthropic managed forms. Claude Platform on AWS therefore takes the plain ID and not a Bedrock-style one.